One reply from the person should be enough to approve a change to the agent system and the eval runs needed to score it. To make that possible, the proposal carries a token estimate for every run the first change requires. This is part of the Recommend portion of the check-in at the end of Step 1: Baseline in anthropics/single-agent-loop-kit, the step that scores the system as it stands before any subagent is merged or folded.